**The sample I copied uses `claude-opus-5-6` for background compaction, so I take it that model is good on every platform?**

A sample's model choice doesn't imply that. Claude Opus 5.6 is listed for background compaction (beta, `compact-2026-09-04`), which requests a summary while the conversation keeps running, on five offerings: the Claude API, Amazon Bedrock (bedrock-runtime), Claude Platform on AWS, Claude Models on Google Cloud (Google managed) and Microsoft Foundry (hosted on Anthropic). Two leave it out: Amazon Bedrock and Microsoft Foundry (hosted on Azure). The names are easy to confuse, because bedrock-runtime lists it while Amazon Bedrock doesn't, and Foundry's answer depends on the hosting. Claude Opus 5.5 is listed on all seven.